**Which step asked for this model run?**

Hendrik, a platform engineer, is building a report that attributes each model run to the step that caused it. His first draft assumes every run sits directly under the incoming request, and many rows fail to match.

In the Claude API's OpenTelemetry traces, an `anthropic.model_request` span represents one run of a model, and its parent is the span of the step that makes the model request. There are four possibilities:

* the API request's span, such as `anthropic.messages.create`
* an `anthropic.session.turn` span, for an agent's turn in a Managed Agents session
* an `anthropic.compaction` span
* on the Messages API, a tool span, if the tool calls a model, as the advisor tool does

Hendrik's report should read the parent's name and bucket each run under one of these four steps.